Four values can explain why a Claude API telemetry destination is disabled. Three of them mark an automatic disable by the API: `sustained_failure`, `invalid_address` and `redirect`. The fourth, `caller`, appears when a caller did the disabling. The value is found in the `reason` of the destination's disabled state, and the beta Telemetry Destinations endpoints name its type `BetaTelemetryDestinationDisabledReason`.